The per-call response limit in Claude connector file transfers (the experimental `io.modelcontextprotocol/files` MCP extension) is 60 seconds. It covers every call to the MCP server, and each of an upload's two calls is subject to it. A slower server can lead Claude to tell the user that it doesn't know whether the tool ran. A Claude chat adds an overall limit of about 200 seconds for both upload calls plus all of their files. Past that, the upload fails or Claude can report the same uncertainty.